**Tuning slow or stalled API responses from a TypeScript agent**

When an application built on the TypeScript Agent SDK needs different timeouts, retry counts or stall detection, the controls are environment variables. The Claude Code CLI subprocess behind `query()` reads them. To deliver them, write each one as a string inside the `env` option. This call spreads `process.env` and then sets a 120000 ms header wait, two retries and a 120000 ms subagent stall limit:

```typescript
import { query } from "@anthropic-ai/claude-agent-sdk";

query({
  prompt: "Analyze this code",
  options: {
    env: {
      ...process.env,
      API_TIMEOUT_MS: "120000",
      CLAUDE_CODE_MAX_RETRIES: "2",
      CLAUDE_ASYNC_AGENT_STALL_TIMEOUT_MS: "120000",
    },
  },
});
```